Delete project in the Compliance API, available to Claude Enterprise organizations, can need several calls to finish deleting a project in the new projects experience that has many sessions. A call can fail partway: a 503 with no error code, or a 429, can arrive after some of the project's sessions are already deleted. The failure does not restore them, and those sessions stay deleted.